**`with()` and `type` in the Claude PHP SDK**

`with()` on beta Managed Agents classes such as `ManagedAgentsTextBlock` no longer takes `type` in the Claude PHP SDK for API version `2026-10-21`. A required `type` that has one possible value is now a string property with that value as its default.

```php
// Before
ManagedAgentsTextBlock::with(text: 'Hello Claude!', type: Type::TEXT);

// After
ManagedAgentsTextBlock::with(text: 'Hello Claude!');
```

PHP throws "Unknown named parameter" if `type:` is left in. In a positional call, the arguments that followed `type` each move up by one.